**What settings does the browser toolset in Anthropic's Python SDK take, and can I swap one out mid-run?**

The browser toolset, `browser_toolset_20260801`, is a single `tools[]` entry that gives the model a family of member tools such as `navigate` and `screenshot`. It accepts five options: `configs`, `url_policy`, `file_policy`, `confirm` and `tool_configs`. Your driver, the subclass of `BetaAbstractBrowserToolset20260801` that reaches your browser, passes them along with `super().__init__(**options)`.

Swapping one on a live instance isn't the way to change it. Build a new toolset with the new option, and create a new runner from `client.beta.messages.tool_runner` to go with it.

The three callbacks also fail closed. If `url_policy`, `file_policy` or `confirm` raises an exception, the call being checked is refused.